**Why does my cluster say `cma-onprem` when everything I read says `cma-server`?**

*New to the team. Our self-hosted Claude Managed Agents Deployment is named `cma-onprem`, yet it sits in a namespace named `cma-server`. Did someone half-finish a rename?*

That mix is expected on an older install. Releases 0.15.0 and earlier used the name `cma-onprem` where later releases use `cma-server`. A deployment first installed at one of those versions can keep its earlier Kubernetes object names through every upgrade with this line in the server values file:

```yaml
earlierNames: true
```

The setting has two limits: it doesn't affect the `cma-server` namespace, and it doesn't affect the `cma-server-image` image. A `cma-onprem` Deployment inside a `cma-server` namespace is consistent with that setting.